**Q: We're on Claude Team with our code on GitHub, so we should be able to use Claude Ship, correct?**

Correct, as far as plan and hosting go. Claude Ship, which reviews pull requests, fixes them, and makes approval decisions under a team's policy, is available on Claude Team and Enterprise plans for repositories on GitHub. Three exclusions apply, though. Anthropic does not make Claude Ship available to organizations that have Zero Data Retention, the HIPAA configuration, or customer-managed encryption keys. An organization on an eligible plan with any one of those three in place cannot use it, so it is worth confirming how your organization is configured.